**Q: To retry a truncated reply in the PHP tool runner, I pass `['max_tokens' => ...]` to `setMessagesParams()`, correct?**

Use `maxTokens` instead. The beta tool runner in Anthropic's PHP SDK, which automates tool calls for the Claude API, uses camelCase parameter keys that mirror the named parameters of `toolRunner()`. For a `$runner` created with `$client->beta->messages->toolRunner()`, the retry looks like this:

```php
use Anthropic\Beta\Messages\BetaStopReason;

$maxTokenCeiling = 8192;

foreach ($runner as $message) {
    if ($message->stopReason === BetaStopReason::MAX_TOKENS->value) {
        $current = $runner->getParams()['maxTokens'];

        if ($current >= $maxTokenCeiling) {
            break;
        }

        $doubled = min($current * 2, $maxTokenCeiling);
        $runner->setMessagesParams(['maxTokens' => $doubled]);
    }
}
```

The stop reason check spots a response that hit the token limit. Calling `setMessagesParams()` in the loop skips the automatic append, which drops the cut-off message, and the next iteration tries again with the doubled limit. The ceiling is your choice, and 8192 is only an example.